Staff at an interior-design studio use "sign in with Google" to reach their mood-board agent. A test upgrade of self-hosted Claude Managed Agents from 0.17.0 boots without complaint, and the developer takes that as proof the access setup is sound.

A clean start proves less than that. Google, like GitHub Actions, has one `issuer_url` for all its customers. People outside the studio can get valid tokens from it, and only the `roles` entries in the server's settings keep them out.

For upgrades from 0.17.0 or earlier, the new release refuses to start with some unsafe entries, but it doesn't catch every one. The developer should change the provider's issuer entry to follow the rules for providers that other organizations share, whether or not the server started.